**Q: I'm collecting CA fingerprints to compare against the Certificates list of our Claude Enterprise MCP tunnel. We have several installs: one is stopped, two share a cluster, and there's an extra Compose host. Which ones count?**

All of them. After you revoke a setup token, print the certificate authority (CA) fingerprint for every install of the tunnel. That includes stopped installs and those that share a cluster or host with another.

On Helm, use each install's own name and its cluster context. On Docker Compose, work from each install's own deployment directory. Your extra host, if it was set up as an added host, uses the CA of its first host. Give the full set to the Owner for comparison with **Certificates** on the tunnel's page.